A Python client reading Claude Managed Agents events over raw HTTP can hang far past its configured timeout when data keeps dribbling in. Each arriving byte restarts the read timer, which is how both `httpx.Timeout(n)` and the `timeout=(c, r)` argument of `requests` behave. A true wall-clock limit has to live in the polling loop itself, which compares `time.monotonic()` against a deadline and bails out on its own. Where possible, hand-written requests give way to the SDK methods `sessions.events.list()` and `sessions.events.stream()`.